Success is not a precondition for moving on to the next graded goal in Claude Managed Agents (beta). A client may chain a new `user.define_outcome` after the rubric was met, after the iteration limit ran out, after the rubric proved a fundamental mismatch for the task, or after an interrupt. On the `span.outcome_evaluation_end` event these cases appear as `satisfied`, `max_iterations_reached`, `failed` and `interrupted`, the terminal results. Seeing `needs_revision` instead means the current outcome is still in progress.